The web search and web fetch tools in Claude Managed Agents (beta) run on Anthropic's side. They do not execute in the sandbox, the isolated workspace where the agent runs commands and works on files. This holds for a cloud environment and equally for a self-hosted sandbox, even though that option runs bash and file tools on your own infrastructure.